Promoting a new agent configuration, or rolling back to an earlier one, needs no deploy in Claude Managed Agents (beta). The server creates a fresh version whenever an update actually changes the agent, and sessions can be pinned to a specific one. The pin is the `version` key of the `agent` argument to the Python call `client.beta.sessions.create`:

```python
agent={"type": "agent", "id": agent.id, "version": agent.version}
```